**Worked example: a first conversation with the head of research**

A developer works through Act 1, "Say hello" (15 minutes), of Anthropic's Research Desk workshop for Claude Managed Agents. She starts the app first:

```bash
git clone https://github.com/anthropics/cwc-workshops.git
cd cwc-workshops/research-desk
npm install
cp .env.example .env.local
npm run dev
```

Before the last command she fills in `ANTHROPIC_API_KEY` and `EDGAR_IDENTITY`, and afterwards she opens http://localhost:3100.

On the Setup tab she clicks **Create your agent**. She now has an Environment, meaning a managed cloud container template with `edgartools` already installed and network access restricted to SEC and package hosts. She also has the head-of-research Agent, so far just the system prompt in `prompts/head_hello_system.md`. She will keep upgrading this agent id for the rest of the workshop.

Chat does not work yet, because two stubs are still empty.

1. In `src/lib/orchestrator.ts` she completes TODO(workshop-1) inside `sendToHead`. A conversation is an event log, so her code appends one `user.message` event to the head's session.
2. In `src/app/api/desk/stream/route.ts` she completes TODO(workshop-2). Reading a session means streaming its events, so she opens `client.beta.sessions.events.stream(...)` and forwards each event to the browser as an SSE frame.

She restarts `npm run dev`, opens **Desk** and says hello, and the reply streams in. To test it she closes the tab and reopens it. The conversation is still there, because the session lives at Anthropic and not in her browser. The workshop calls this durable event log "the whole workshop in miniature."